"Nothing in this name mentions our company, so what keeps it to our workspaces?" a developer on a wine-pairing app asks. She is reading the access policy for the key that her team will manage itself on Claude Platform on AWS, and it grants access to `aws-external-anthropic.amazonaws.com`.

Her observation is correct. That name is an AWS service principal, the identity that a customer-managed encryption key (CMEK) policy lets in, and all organizations on Claude Platform on AWS share it. The boundary comes from a condition instead:

```json
"ArnLike": {
  "aws:SourceArn": "arn:aws:aws-external-anthropic:*:<AWS_ACCOUNT_ID>:workspace/*"
}
```

With `<AWS_ACCOUNT_ID>` set to the account hosting her organization, the principal's access reaches only workspaces in that account. Two statements name the principal, `AllowClaudePlatformOnAWSCrypto` and `AllowClaudePlatformOnAWSDescribe`, and `aws:SourceArn` has to stay on both of them.